**Q: I'm writing an MCP server, and I read that discovery is optional. So I can leave that method out, right?**

No, the optional part applies to clients only. Under the Model Context Protocol (MCP) specification version 2026-07-28, servers **MUST** implement `server/discover`, the method that reports a server's supported protocol versions, capabilities and identity. Clients are the side that gets a choice: a client may call `server/discover` before its other requests, or it may skip the call, send any RPC directly, and handle `UnsupportedProtocolVersionError` when the server does not support the requested version. Your server therefore has to answer `server/discover` even though some of the clients that connect to it will never send it.